The `web_search_tool_result` block is where the Claude Messages API reports whether a call to the web search tool worked. The HTTP status does not carry that information, since the API answers 200 even when the tool hits an error such as a rate limit. A failed search has a `content` value that is one object rather than a list, with type `web_search_tool_result_error` and an `error_code`:

```json
{
  "type": "web_search_tool_result",
  "tool_use_id": "srvtoolu_a93jad",
  "content": {
    "type": "web_search_tool_result_error",
    "error_code": "too_many_requests"
  }
}
```